## A session with its own key: reported or blocked

A developer who runs Claude Code with `ANTHROPIC_API_KEY`, `ANTHROPIC_AUTH_TOKEN`, or `apiKeyHelper` on a computer whose managed settings name the organization meets one of two results. Either the session fails to start, or it runs and reports to the OpenTelemetry collector from the organization's Enterprise Admin Console. The managed setting in use decides which: `forceLoginOrgUUID` keeps the session from starting, while listing the organization in `allowedAdminConsoleOrgUUIDs` lets it send to the collector.